A startup making a real-estate listing writer plans to bill agencies using only its server's own credential. Its developer sees a workspace setting that mentions OAuth tokens and decides it can stay empty, because the product will never send requests with an agency's token.

The setting is required anyway. In Linked billing, the beta feature that lets customers pay for Claude API usage through their own Claude organization, each OAuth app has a default workspace, stored as `connection_token_workspace_id`. It is the single workspace of the startup's organization in which requests run when they use a customer's own access token.

Every new app must have one, whether or not those tokens are ever used. Linking depends on it: the final exchange of a one-time code for a connection fails with `unauthorized_client` when it is missing.